Reporters on a newsroom's data desk often come back once Claude has finished an election turnout dataset. One asks why a district was dropped, another wants a chart pack. The current code opens a fresh session each time and pastes in a recap of the earlier work.

That recap is unnecessary in Claude Managed Agents (beta). The dataset was produced as an outcome, a goal graded against a rubric, and the session stays usable once the outcome reaches a terminal result (`satisfied`, `max_iterations_reached`, `failed` or `interrupted`).

For the question about the district, send a `user.message` to the same session and continue conversationally. For the chart pack, which is a new deliverable, send another `user.define_outcome` with its own rubric. The session keeps its history across chained outcomes. Only one outcome runs at a time, so wait for the previous terminal `span.outcome_evaluation_end` before defining the next.